The `next_page` token drives the loop for the Compliance API's project and attachment lists (Claude Enterprise). It is opaque: send it back as the `page` query parameter and repeat until `has_more` is `false`. A page can hold fewer than `limit` entries, or none, while `has_more` is `true`, so don't stop early. The `first_id`/`last_id` cursors of chats and the Activity Feed aren't used here.

```bash
curl --fail-with-body -sS -G \
  "https://api.anthropic.com/v1/compliance/apps/projects/claude_proj_01KGp4eZNug9ri4kE35RSppq/attachments" \
  -H "x-api-key: $ANTHROPIC_COMPLIANCE_ACCESS_KEY" \
  -H "anthropic-version: 2026-10-21" \
  --data-urlencode "page=$NEXT_PAGE"
```